`Input should be 'running', 'completed' or 'failed'` is the validation message that the Claude Messages API sends when a `tool_result` block has an unrecognized `status`. The field belongs to async tools and takes exactly three values: `"running"`, `"completed"` and `"failed"`. Anything else leads to a 400 `invalid_request_error`. Replace the bad value with one of the three, as in this block:

```json
{
  "type": "tool_result",
  "tool_use_id": "<id of the tool_use block>",
  "status": "completed",
  "content": "All 12 files were converted."
}
```